**I built a tiny demo, a one-line system prompt and two short questions, to try prompt caching with Claude. Turn two has `diagnostics: null` and no cache reads. Is cache diagnostics buggy?**

It's most likely working. On a Messages API turn with a real `previous_message_id`, `diagnostics: null` says your two requests match. It doesn't say that the prompt cache had an entry to serve, so `usage.cache_read_input_tokens` can still be low or zero.

Two causes produce this pairing. The cache entry had expired before the second request, or the prompt is shorter than the minimum cacheable length. A one-line system prompt makes the second cause the first suspect. Retry with a prompt above that minimum, and send the two requests close together.